## Where to check that a client supports file uploads

Whether a client can upload is something an MCP server reads from each individual tool call, in the declaration inside `params._meta`. It isn't a reason to hide the tool. If an account is meant to see a tool that receives files from Claude, that account gets it every time it asks for the server's tools, whether or not the request declares `io.modelcontextprotocol/files`, the experimental files extension. So the tool appears in every `tools/list` response to that account, and the server then checks what every `tools/call` declares.